**Q: I found a file called `audit.jsonl` in my Claude Desktop on 3P data. What's in it?**

That's the session audit log. Claude Desktop on third-party (3P) writes it as a session in the Claude tab runs on the device. It sits in the session's working directory, under `local-agent-mode-sessions/` in the application-data directory.

The file holds the conversation's content. The app appends the full text of your prompts, Claude's responses, and tool inputs and results, such as the text of a file that Claude reads or writes. It also records any thinking text that Claude returns, permission decisions, and session details such as the model and token usage. Code sessions don't write this file.